An agricultural advice line answers farmers' pest-control questions with Claude Fable 5.2 (`claude-fable-5-2`). When a question is declined on policy grounds, home-made code notices and sends a second request to another model.

The Claude API can do this itself through refusal fallbacks, which are opt-in: without them, a refused request simply stops. With the server-side `fallbacks` parameter, a policy decline makes the API re-run the same request on the fallback model inside the same call. Including `fallbacks` by default is recommended for `claude-fable-5-2` code.

The feature is in beta. A Python request sets `betas=["server-side-fallback-2026-07-01"]` and, for example, `fallbacks=[{"model": "claude-opus-4-8"}]`. The fallback model can refuse too; `stop_reason: "refusal"` on the final response means the whole chain refused. The Batches API rejects the parameter, and it is unavailable on Amazon Bedrock, Vertex AI and Microsoft Foundry.